A developer whose mobile app never uses virtual backgrounds or screen sharing still cannot strip those modules out of the Zoom SDK to save space, because every feature is compiled into one bundle. In August 2024, a post on the Zoom Developer Forum stated that there were "no new updates regarding reducing size of SDK". The Zoom plugin's SDK Size Optimization guide names this as its key limitation: Zoom offers neither modular SDK downloads nor feature exclusion.